Marcus, a data analyst trying out Anthropic's Agent SDK workshop (anthropics/agent-sdk-workshop), is defining a helper that has to look things up as well as write. He needs to tell it which tools it may call, and he would prefer not to type every name from a group by hand.

The place for this is the `tools` field of the sub-agent's Python `AgentDefinition`. A sub-agent is a specialist that the main agent delegates to, and `tools` lists what that specialist can use. In the workshop, each name follows the pattern `mcp__category__tool`, with double underscores between the parts. Marcus can list individual names when he wants only a few. For everything in a category, he uses the workshop's `_tools_for(...)` helper, which supplies whole categories at once.